Up to 40% more productivity in web development and content creation workflows is the headline figure in Anthropic's case study of HubSpot. Claude was one contributor among others: HubSpot's marketing team said the increase came "thanks in part" to using it. The statistic is illustrative rather than a general expectation, since it was drawn from HubSpot's own analysis of select implementations in specific departments through 2025, and configuration, usage and context all change the outcome.